**Decision guide: viewing or exporting your Claude memory**

Claude memory can be exported for a backup or to migrate to another AI provider, just as memories from other providers can be imported into Claude. In the new memory experience there are three ways to get at what Claude has saved, and the right one depends on the goal.

**To read what is stored,** use Settings. Select "Open" next to Claude's memory in Settings > Your Claude; in the older Settings layout, go to Settings > Memory. Claude Duet's working notes are not part of this view, and removing them means deleting your Claude Duet data.

**To get text that you can copy,** ask in a chat:

```
Write out your memories of me verbatim, exactly as they appear in your memory.
```

Copy the reply into a local file on your computer. The file works as a backup and as material to bring to another AI service.

**To download files,** go to Settings > Your Claude on the web or Claude Desktop and select "Export" next to Export memory. The download is a .zip of Markdown files. This choice has conditions that decide whether it is visible at all:

- It is absent when memory is off.
- It is absent when data export is blocked.
- On Team and Enterprise plans, users see it only when "Allow members to export their own data" is on for their organization.
- Owners on Team and Enterprise plans don't see it.

In short, Settings with "Open" is for inspection, the chat request yields copyable text, and "Export" yields Markdown files where the option appears.